**Q: As an admin, if I put `disableAllHooks` in managed settings, do our own company hooks survive? And what happens to apps built on the Agent SDK?**

Your company hooks stop. When managed settings set `disableAllHooks` to `true`, Claude Code disables every configured hook, and managed hooks are included.

```json
{
  "disableAllHooks": true
}
```

Hooks that the Agent SDK registers in process are the exception and keep running. That exception requires Claude Code v2.1.242 or later, so confirm the version before depending on it. If what you want is to keep your organization's hooks while blocking developers' user, project, and local hooks, the managed key `allowManagedHooksOnly` does that.